A turn in Anthropic's road trip planner quickstart can end without any reply when the API is overloaded and the Claude Managed Agents session has exhausted its retries. Resending the same message is one way forward; choosing a different model for the next trip is the other. The sign of this case is a `session.error` in the app's rail, just before the turn ends, carrying `model_overloaded_error`.